**`resource_arn` of a Managed Agents agent on Amazon Bedrock**

`resource_arn` is a field of the agent object that Claude Managed Agents on Amazon Bedrock (beta) returns from `POST /anthropic/v1/agents`. It holds the ARN of the agent itself, not the ARN of an IAM role. The value never changes. For an agent that was created without one, the field is null.